A common mistake when starting a Claude Managed Agents (beta) session is to put the model name, system prompt or tool list directly at the top level of the request. These settings describe the agent, not the run, so `model`, `system` and `tools` must stay out of the top level of `sessions.create()`. Changing them for just one session is done by overriding the agent configuration for that session. Their home is `agents.create()`.